**Q: Swapped our old workspace key for a service account key, changed nothing else, and now Claude returns "This API key is not scoped to a workspace." Bad key?**

A: The error points to the key's scope: the new one is scoped to the organization, so it works in several workspaces and each Claude API request has to name one. When the `anthropic-workspace-id` header is missing, the API returns a 400 with this error object:

```json
{
  "type": "invalid_request_error",
  "message": "This API key is not scoped to a workspace, so this request must include the anthropic-workspace-id header with the ID of the workspace to use. Add the header, or use an API key that is scoped to a workspace."
}
```

Either send the header with your workspace's ID, or switch to a key scoped to that one workspace.